**`starting_at` and `ending_at` in the last second of a minute**

`starting_at` and `ending_at` define the date range on `GET /v1/organizations/analytics/usage`, the Claude API's beta Get Token Usage By Dimension endpoint. A value for either parameter that falls in the last second of a minute, such as 23:59:59, counts as the start of the next minute. These two values therefore mark the same end of range:

```
ending_at=2026-03-31T23:59:59Z
ending_at=2026-04-01T00:00:00Z
```